**Q: We pin our dependencies tightly and only upgrade when we must. Which release of the Anthropic Python SDK first supported each of the Claude models that arrived between April and July 2026?**

From mid-April through July 2026, the Anthropic Python SDK added these model IDs:

- `claude-opus-4-7` arrived in version 0.96.0 on 2026-04-16.
- `claude-opus-4-8` arrived in version 0.105.0 on 2026-05-28.
- `claude-mythos-5` and `claude-fable-5` arrived together in version 0.108.0 on 2026-06-09.
- `claude-sonnet-5` arrived in version 0.114.0 on 2026-06-30.
- `claude-opus-5` arrived in version 0.120.0 on 2026-07-24.

A team pinned at 0.114.0, for example, has the release that added `claude-sonnet-5` but is still behind 0.120.0, the one that added `claude-opus-5`.